**The life of a setup token, from creation to revocation**

Follow one setup token for an MCP tunnel in Claude Enterprise through its stages.

*Before it exists.* The first question is whether it is needed. A team that brings its own certificates uses no setup token, and its certificate upkeep differs from what setup-created certificates require. The token matters when the setup component of the tunnel stack creates the certificates.

*In use.* The token gives the setup component three abilities on the tunnel's certificate authorities (CAs): adding, viewing and revoking. The component adds its CA through the tunnel certificate API, an Anthropic API in beta. A team's own code can call that API with the setup token, provided that it sends the required header `anthropic-beta: mcp-tunnels-2026-06-22`. Setup fails if the tunnel already has two unrevoked CA certificates, even when one of them has expired.

*What it doesn't do.* Connecting a tunnel client and letting it receive requests is the work of a different credential, the connect token. That one stays in service, and it is renewed when an Owner creates a new one and you swap it in.

*After setup.* An Owner revokes the setup token. Letting it lapse is not equivalent. Each tunnel has room for 20 setup tokens, and an expired token holds its slot until it is revoked. If a team ran setup 20 times with a new token each time and revoked none, the tunnel would be at its maximum with every token long expired. The 20 connect tokens are counted the same way.